The `data_refreshed_at` timestamp (Java, PHP: `dataRefreshedAt`; C#, Go: `DataRefreshedAt`) accompanies each response from Claude Platform's Usage and Cost Analytics API (beta header `analytics-usage-cost-2026-08-24`), but it isn't proof that a month is complete. The timestamp can be later than the month's end, the rows can add up, and the month can still be incomplete. Usage and cost can change later under the API's data freshness rules, and no fixed date makes a month final.